**In the Claude Java SDK, class-derived structured outputs schemas made every property required. Is PHP the same, or can I have optional fields?**

PHP differs. When the Claude PHP SDK builds the JSON schema for Claude's response from your model class, nullability decides the matter. A nullable property, written `?type`, becomes an optional field. Any property that isn't nullable becomes required.

```php
use Anthropic\Lib\Concerns\StructuredOutputModelTrait;
use Anthropic\Lib\Contracts\StructuredOutputModel;

class Profile implements StructuredOutputModel
{
    use StructuredOutputModelTrait;

    public string $email;
    public ?int $age;
}
```

In the schema for `Profile`, `email` is required and `age` is optional. To make a required field optional in the PHP SDK, add the `?` to its type declaration; to make it required again, remove it.